If the Security posture page in claude.ai shows a member no results, no **Turn on** button, and a notice to ask an organization owner, the page has been turned off and that member's access comes solely from a custom role's **Security posture** row. The notice mentions an owner, yet a Primary owner or someone with **Owner access** through a custom role has the button too and can restore the page. All members able to see the page read **Security Center is off** in the meantime.